Proactive replies are a Claude Tag feature that lets Claude respond to channel messages that do not mention @Claude. With proactive replies turned on in an IT help channel where Claude has been given the job of answering requests, Claude replies to each new request in that request's thread without being tagged. For example, an employee can post a policy question with no mention of Claude and still receive a reply in the thread.